For a life scientist who has only a few spare minutes at a time, lesson length matters. On Claude Academy there is a course whose lessons never run shorter than 2 minutes or longer than 7, and where the majority of lessons ask the learner to do a practical exercise in Claude. This format belongs to AI Fluency for Scientists, a beta course.